**Porting from Microsoft Foundry to `bedrock-mantle`. Will defining tools inside messages carry over?**

Don't plan on it. Inline tool definitions (beta `inline-tools-2026-09-15`), which define a tool inside a message, are documented for the Claude API, Claude Platform on AWS, Claude Models on Google Cloud (Anthropic managed) and Microsoft Foundry. Claude in Amazon Bedrock (`bedrock-mantle`) is absent from that list, and so is Google Cloud Vertex AI. What those two platforms do have documented is by-reference tool changes, under beta `mid-conversation-tool-changes-2026-07-01`. By-reference changes are documented on the four inline-tools platforms as well, six in total, so for your move they are the option that is documented on both Foundry and Bedrock.